Picking an Azure role for keyless Foundry access from the Claude Office add-in involves several look-alike names. A role limited to OpenAI models, Cognitive Services OpenAI User, does not fit. Neither does Foundry User / Azure AI User, a renamed role that governs the Foundry agent and project plane, a separate data plane. Direct model inference needs the data-plane role that the claude-for-msft-365-install plugin names for this path: Cognitive Services User.